**Human review before care or coverage decisions**

Decisions about a patient's care, or about coverage, should not be driven by Anthropic's healthcare plugin unless a qualified person reviews them. The plugin has no validation for clinical use and is not a medical device. It is offered as-is so that it can be evaluated against test and sandbox systems while development continues. These conditions come from the experimental notice in the README of Claude for Healthcare, the plugin hosted in the GitHub repository anthropics/healthcare, and the notice covers everything the plugin contains.